Version `text_editor_20250728` of the text editor tool is accepted by Claude Sonnet 5.6, and no other version is. The tool's name has to be `str_replace_based_edit_tool`. A migration from Claude Sonnet 4 involves two related tasks. First, delete any code written for the `undo_edit` command. Second, if the application also uses code execution, upgrade that tool to `code_execution_20260521`.